**Q: On Claude Platform on AWS, I picked our KMS key while creating a new workspace and it failed. The same key works on our other workspaces. Why?**

Check whether your key policy lists workspaces. If it does, the order of steps is the cause: a policy like that can't name a workspace that doesn't exist yet, so selecting the customer-managed encryption key (CMEK) during creation fails. Create the workspace first, without choosing the key. Once it exists, add the workspace to the key policy, in each list of workspaces that the policy contains, and then attach the key.